A backend developer is writing a server for the Model Context Protocol (MCP) and wants to know the rules for optional add-ons to the protocol. A search turns up a detailed proposal, and she is about to copy its requirements into her team's design notes.

The proposal is SEP-2133, titled "Extensions", a Standards Track proposal by Peter Alexander. It was created on 2025-01-21 as pull request #2133 in the modelcontextprotocol repository and reached Final status. MCP preserves it as a historical record of the design as it was accepted, so protocol changes made after finalization do not appear in it.

She can read SEP-2133 to understand how MCP extensions were originally designed. For the requirements that her server has to meet, she should use the current MCP specification and its changelog, which are authoritative.